# Design note: how rename and fork treat transcripts in the Claude Agent SDK

The Claude Agent SDK for Python stores every conversation as a JSONL transcript. Two of its session management functions (`claude-agent-sdk` v0.1.51 and later) let users reorganize their history, and neither one rewrites existing conversation data.

## Renaming adds an entry

`rename_session()` gives a session a name that the user picked by adding a title entry to the end of its transcript.

```python
from claude_agent_sdk import fork_session, rename_session

rename_session(sid, "Haiku corner", directory=DEMO_DIR)
```

Here `sid` is a stored session's ID and `DEMO_DIR` is its project directory. The next `list_sessions()` call reports the name as `custom_title`, and `summary` shows the same text. No file rewrite takes place, which keeps the operation cheap. Repeating it is safe too: after two renames of one session, the later title is the one in effect.

## Forking writes a second file

`fork_session()` copies the transcript into a new file and assigns freshly remapped message IDs. The session it copied from is not modified.

```python
fork = fork_session(sid, directory=DEMO_DIR, title="Worktree CLI names (round 2)")
print(fork.session_id)
```

A "try a different approach" feature rests on this call. The user holds on to the original thread and receives a separate one for experiments.

## Consequences for the UI

- A rename control can stay enabled after a session has been named, since a new title simply supersedes the old one.
- A fork has its own ID, returned as `fork.session_id`, and can be titled at creation through `title`.
- Forking doesn't run the agent. The new transcript waits on disk until the app resumes it with `query()`.